**Predicting whether a strong or a small Claude tier wins on cost**

Token mix, turn count and response to effort hint at where the cheapest acceptable Claude configuration lies. An app that generates much output across many turns and reacts to effort changes tends to land on a top tier at low effort. One that mostly reads input, answers once and barely reacts to effort is governed by per-token price, so the search descends fast to smaller tiers; this is the exception class. Making the distinction is the job of the round-0 diagnostic.